**Q: Where's the reasoning toggle in a Claude Managed Agents agent definition? I've looked everywhere.**

There is none to find. In Managed Agents, thinking (Claude's reasoning before it answers) is always on. The product sets the thinking configuration itself, so the agent definition has no `thinking` field to enable, disable or customize. That differs from the Messages API, where a request can carry a `thinking` field.

You can still influence how much reasoning happens. Set effort on the agent's model, which changes how readily and how deeply Claude thinks. To see that thinking took place, watch the session events for `agent.thinking`. That event has no text, so it reports thinking without showing the reasoning.